A basePath or proxy mismatch is the cause to suspect when a Zoom UI Toolkit app runs locally and fails in production. Missing CSS or unsupported feature config is the suspect when only part of the UI is broken. Bad session config, or a JWT that is missing or invalid, is the place to look when a session won't join. These three pairings form the fast decision tree of the UI Toolkit 5-Minute Preflight Runbook, in the partner-built Zoom plugin of anthropics/knowledge-work-plugins.